Any subpoena that goes beyond routine third-party document scope calls for outside counsel, according to the warning at the top of the triage memo in Anthropic's claude-for-legal litigation-legal plugin. The same warning reserves four tasks for licensed counsel who know the forum: jurisdiction-specific analysis, objections finalization, motions practice, and merit calls on privilege. The memo only classifies and scopes, so that deadlines, holds and engagement can be decided quickly, and its rule references are starting-point heuristics. The subpoena-triage skill heads this warning "NOT A SUBSTITUTE FOR OUTSIDE COUNSEL."